The `github-actions` issuer below shows how the Anthropic Python SDK registers GitHub Actions as an OIDC identity provider for Workload Identity Federation (WIF). Its `issuer_url` is `https://token.actions.githubusercontent.com`, and its `jwks` setting is `discovery`, the type meant for providers that serve `/.well-known/openid-configuration` at the issuer URL. The client must be authenticated with an `org:admin` OAuth access token rather than an Admin API key.

```python
import anthropic

client = anthropic.Anthropic()

issuer = client.organization.federation.issuers.create(
    name="github-actions",
    issuer_url="https://token.actions.githubusercontent.com",
    jwks={"type": "discovery"},
)

print(f"id: {issuer.id}")
```